Two cleanup steps are conditional after you fix the domain or ID of a Claude Enterprise MCP tunnel (release 3.0.0 or later for research preview tunnels). Ask three questions about any other tunnel. Did this install or an added host use its ID or tokens? Did setup run for it? Does it list this install's certificate authority (CA)? If every answer is no, omit the CA fingerprint comparison and the revocations on that other tunnel. A single yes makes both necessary and identifies that tunnel as the wrong tunnel.